A cheaper Claude configuration for a restaurant-review analyzer is ready for its last eval run. The developer intends to look at the results and then decide whether they are good enough.

In a cost-reduction search, that decision rule is written first. The joint confirm, the final run that tests model, prompt and effort together, is judged against three adoption gates registered before it fires:

1. Quality band: the held-out score stays within a named band of the incumbent configuration.
2. Cost margin: the candidate is strictly cheaper beyond a registered margin, at the stated pricing basis.
3. Mechanism: the predicted cause shows up in the measurements, such as fewer tool calls after removing duplicate lookups.

All three must pass. A cost tie with the right mechanism is a rejection, and so is a cost win with the wrong one.